A developer at an advisory firm is writing an internal guide and needs the exact names of everything his colleagues' AI assistant could call after they add a financial metrics plugin. Finance Toolkit, listed in the Claude marketplace, shows 24 tools on its page. In the listed order, they are `efficiency`, `liquidity`, `profitability`, `solvency`, `valuation`, `breadth`, `momentum`, `overlap`, `volatility`, `models`, `performance`, `risk`, `options`, `government`, `macroeconomics`, `environment`, `jobs`, `rates`, `fixed_income`, `discovery`, `market_data`, `search_categories`, `search_by_category` and `search_metrics`. He copies them as written, noting that every name is lowercase and that five contain underscores: `fixed_income`, `market_data` and the three that begin with `search_`. His guide records these as the tools of a plugin whose listing claims 200+ financial metrics.